If no settings level chooses a model for Claude Tag in a Slack workspace, Claude falls back to the product's default model. Where a choice has been made, it may name either a model line or a specific model identifier, so a configuration reading it should expect both forms. The Anthropic Terraform provider surfaces this choice as `settings.model` on `anthropic_beta_claude_tag_slack_workspace`.

```hcl
output "chosen_model" {
  value = data.anthropic_beta_claude_tag_slack_workspace.main.settings.model
}
```